The developer of a real-estate listing assistant set the `anthropic-workspace-id` header through the client's `extraHeaders`, because the API key isn't scoped to one workspace. After the tool runner was added to look up properties, the header went missing from those requests.

In the Claude API PHP SDK, the tool runner and the Managed Agents methods send `extraHeaders` of their own, and these replace whatever the client defined. Client-level `extraHeaders` is therefore the wrong place for the workspace header. A middleware, a function registered on the client that can edit each request, sets a header that does reach those methods:

```php
use Anthropic\Client;
use Psr\Http\Message\RequestInterface;
use Psr\Http\Message\ResponseInterface;

$workspaceMiddleware = function (RequestInterface $request, callable $next): ResponseInterface {
    if (!$request->hasHeader('anthropic-workspace-id')) {
        $request = $request->withHeader('anthropic-workspace-id', 'wrkspc_...');
    }

    return $next($request);
};

$client = new Client(requestOptions: ['middleware' => [$workspaceMiddleware]]);
```